# Keeping the prompt for write tools in scheduled tasks

An administrator of Claude Desktop on third-party (3P) may want a user to approve a built-in connector's write calls in scheduled runs. Waiting for approval is the default, but some calls skip it. In the Claude tab in **Auto**, the safety classifier settles most of them. In the Code tab, from version 20.12914.0, most Microsoft 365 write tools proceed in **Auto** or bypass permissions mode, and setting `mcpScheduledTaskApprovalLifetimeDays` doesn't change that. The way to retain the prompt is to set the tool to `"ask"`.